The onboarding checklist at a public-library catalog vendor has a step that nobody can complete: "Admin generates a coding-assistant credential and emails it to the new developer." The admin opens the Claude Console, finds the Claude Code workspace, and sees no way to make a key there.

The step should be deleted, because Claude Platform handles both membership and keys at sign-in. When a member of the organization signs in to Claude Code with their Claude Console account, they are added to the Claude Code workspace automatically. The first such sign-in is also what makes Anthropic create the workspace. Claude Code then mints a per-user API key for that member in the workspace.

Keys in this workspace cannot be created manually from the Console. The corrected checklist line reads: the new developer, as a member of the organization, signs in to Claude Code with their Console account.